**Q: When an Excel chart goes into a pitch deck under the Pitch Agent's standards, the data table behind it stays out, doesn't it?**

Yes, only the chart is pasted. That is the first of four instructions for pasting charts from Excel in `formatting-standards.md`, the reference of the Pitch Agent's pitch-deck skill in Anthropic's anthropics/financial-services repository: paste the chart alone and do not include source data tables. The chart should then be resized to fill its designated area so that it does not appear as a tiny thumbnail, with its aspect ratio maintained to avoid distortion. The last instruction is to verify readability, meaning that axis labels, legends and data labels must be legible.